**`BrowserToolUseBlock` in the Claude Messages API**

`BrowserToolUseBlock` is a union type in the Claude Messages API, with one variant per browser action, such as `find`, `screenshot` or `left_click`. All variants share six fields: `type` is `"tool_use"`, `id` is a string, `caller` is a `ToolUseCaller` saying which party invoked the call, `input` is an object specific to the action, `name` gives the action, and `toolset_name` is `"browser"`. The `find` variant has this shape:

```
BrowserFindToolUseBlock
  type: "tool_use"
  id: string
  caller: ToolUseCaller
  input: BrowserFindInput
  name: "find"
  toolset_name: "browser"
```